A team tuning prompt caching on the Claude API wants cached input and cache creation tokens reported next to uncached input and output tokens. It may also want to see how much it uses server-side tools such as web search. In a Claude Console organization, all four token measures and server tool usage are available from the legacy Usage and Cost API, at `/v1/organizations/usage_report/messages`. Admin API credentials are required, and new integrations are pointed to the beta Usage and Cost Analytics API.